A solo general counsel sees many cells in his contract grid marked as needing his judgment and wonders why the tool did not leave more of them as answered. The `/tabular-review` skill in the corporate-legal plugin (anthropics/claude-for-legal on GitHub) ranks failures, and the ranking explains part of this. Each cell has a state and a supporting quote. The state `unclear` means something is there that cannot be classified confidently, and `needs_review` means a human must decide. A cell with `state: answered` whose quote does not match the document counts as a higher-severity failure than either of those, because it misrepresents the evidence trail. For that reason the skill's instruction to Claude for such cells during normalization is "Downgrade aggressively."